**Checking which prices were applied to a model (TypeScript Agent SDK)**

A model's most recent request can be priced at list price, priced from a `modelPricing` table, or matched by neither. The Claude Agent SDK for TypeScript reports these three outcomes as `list`, `managed` and `unknown`, respectively, inside the `ModelUsage` per-model statistics of result messages. On Claude Code v2.1.246 or later, the optional field that carries the outcome is `costBasis`.

```typescript
function noPriceTableMatched(usage: ModelUsage): boolean {
  return usage.costBasis === "unknown";
}
```